Lars is writing result checks for a Rust assistant used by a sailing club. He assumed every tool describes its results as a set of named fields, so his code rejects a weather tool that returns a plain list of alerts.

The assumption is too narrow. In the Model Context Protocol (MCP), a tool may declare an `outputSchema` describing its `structuredContent`, and the root of that schema may be any JSON Schema, not just an object. The `get_alerts` tool, for one, uses an array-rooted `outputSchema`. Lars should compile whatever the tool declares with the `jsonschema` crate, where `schema` comes from rmcp's `tool.output_schema`:

```rust
let schema = Value::Object(schema.as_ref().clone());
let validator = Validator::new(&schema).with_context(|| {
    format!("Failed to compile output schema of tool {}", tool.name)
})?;
```

An array root is a feature of the `2026-07-28` revision. An rmcp client reaches it through `ClientLifecycleMode::Auto`, because `serve` alone performs only the legacy handshake.